# Field Notes: Connecting, Configuring and Extending Arfiti in Claude

Four parts of the Arfiti plugin for Claude deal with setup: the connection, the accounting configuration, country extensions and the end of a migration.

**Connection.** The plugin's connector shares the plugin's name, Arfiti, and it connects to this host:

```
mcp.arfiti.com
```

**Configuration.** Problems in the accounting setup belong to the `arfiti-configuration` skill. It resolves one problem at a time through the MCP (Model Context Protocol) tools. The areas that it covers include:

- accounts and posting profiles;
- transaction-type posting links;
- fiscal periods;
- payment terms;
- tax codes.

A problem with a fiscal period or with a tax code, for instance, falls within that scope.

**Extension.** A country plugin can be designed by the user with this slash command:

```
/author-country-plugin
```

Two kinds of country plugin are named for the command: a payroll calculator and a VAT declaration. Whichever is chosen, the result works with the user's Arfiti company through the same connector.

**Migration close.** An ERP (enterprise resource planning) migration is finalized with a different command:

```
/close-migration
```

Final verification is run, a summary of the migration is presented, and the user receives advice on next steps for going live with Arfiti.

The four parts are of different kinds. Arfiti is the connector, `arfiti-configuration` is a skill, and the two names that begin with a slash are commands.